**Stepping away in the middle of a web task**

A real estate agent has asked Claude to collect rental listings from several websites, and ten minutes in he has to leave for a showing. He wonders whether he must sit and supervise until the job ends.

He doesn't. While Claude works in the built-in browser of Claude Desktop, he can follow along in the side panel beside the conversation, or move on to something else. He can also keep steering the task from the web or his phone, for instance to narrow the neighborhoods, as long as Claude Desktop stays open and online on his computer. Back at his desk, any link he selects in the conversation opens in that same side panel.

The built-in browser is included with Claude Desktop for macOS, Windows, and Linux (beta) on Pro, Max, Ultra, Team, and Enterprise plans, unless an organization's owner has turned it off.